**Once Claude hands back the rewritten product CSV, what am I supposed to do with it?**

You import it yourself, and you check the first few products before letting the import run. That applies to the CSV path of the catalog refresh in the seo-ai-visibility skill (Anthropic's small-business plugin), which is used when a store is not on Shopify or Wix. Claude is told to lay out these steps plainly for the owner, and the skill supplies the wording:

> "Export your products to CSV, send me the file, and I'll send back a version with the titles, descriptions, alt text, and SEO fields rewritten. You import it and check the first few before letting it run."

The export, the import and that early check are the owner's steps, while the rewriting is Claude's.